**The `content` list of a Claude API response with citations**

The `content` field of a Claude API response holds several `text` blocks when citations are enabled. Blocks that make claims drawn from the document carry a `citations` array. Introductions, headings and line breaks arrive in text blocks without citations. Reading code must accept both kinds and concatenate the blocks in order to rebuild the answer. In Python with the `anthropic` SDK, where `response` is the result of `client.messages.create`:

```python
answer = ""
for content in response.content:
    if content.type == "text":
        answer += content.text
        if hasattr(content, "citations") and content.citations:
            for citation in content.citations:
                print(citation.cited_text)
```